As an integration test, a developer at a water utility flips the default access for a whole collection of twelve plugins and asserts that twelve change records appear. The test finds one and fails.

One is the correct number. In a Claude Enterprise organization, changing a marketplace's default installation setting puts a single `marketplace_updated` event on the Compliance API Activity Feed. No per-plugin events are written, even though the organization-wide value changes for every plugin that inherits the default.

The assertion should expect that lone event. To verify the effect on individual plugins, read them through the Plugins API with `GET /v1/organizations/plugins/{plugin_id}/installation_settings`. Code that consumes the feed should also remember that `marketplace_updated` has a second trigger, an administrator or owner starting a synchronization in claude.ai, so the event alone does not prove that the default changed.